"How do I know it really settled?" A developer at an escape-room chain asks this after creating a hint-giving Claude agent and its environment with Terraform. The apply finished without errors, but she wants a quick confirmation.

With the Anthropic Terraform provider, which is in beta, the check is one more plan straight after the apply:

```bash
terraform apply
terraform plan
```

The expected report from that second command is `No changes`. Since she hasn't touched `main.tf` in between, Terraform should find nothing to do.

If the plan instead proposes changes that she never made, the result counts as a provider bug. The place to report it is the GitHub repository `anthropics/terraform-provider-anthropic`, at https://github.com/anthropics/terraform-provider-anthropic/issues.